**`managed-agents-2026-04-01` on Delete a Credential requests**

`managed-agents-2026-04-01` is the value of the `anthropic-beta` header in Anthropic's example requests for Delete a Credential, the beta Claude API endpoint that removes a credential from a vault. Those examples pair it with the version header set to `2026-10-21`. As curl options, the two headers read:

```bash
-H 'anthropic-version: 2026-10-21' \
-H 'anthropic-beta: managed-agents-2026-04-01'
```